**After the first reads, and again after the tests**

Two points in a coding agent's transcript are where guidance from a stronger model drives improvement. One is soon after the agent has done a handful of exploratory reads. The other, reserved for difficult tasks, is when written files and test results are already visible. Advice at these points raises intelligence at similar cost when it cuts tool calls and shortens the conversation overall. On the Claude API, the executor model requests such guidance through the beta advisor tool, `advisor_20260301`.